**Odd design: why are server tools set on the model rather than the session? I wanted to vary them per conversation.**

`LanguageModelSession` belongs to Apple, so Claude for Foundation Models (beta Swift package, OS 27 betas) puts the setting on its own type, `ClaudeLanguageModel`. Server tools are the ones that run on Anthropic's infrastructure: web search, web fetch and code execution. To vary them by conversation, construct one `ClaudeLanguageModel` per tool set and give each session the one it needs:

```swift
let fullModel = ClaudeLanguageModel(
  name: .sonnet5,
  auth: auth,
  serverTools: [.webSearch(maxUses: 5), .codeExecution]
)
let codeOnlyModel = ClaudeLanguageModel(
  name: .sonnet5,
  auth: auth,
  serverTools: [.codeExecution]
)
```

A session created with `fullModel` has search and code execution, while one created with `codeOnlyModel` has code execution alone.